**Logging what a revocation actually did**

Recording only the status code hides the outcome of a Claude Platform OAuth (beta) revocation, since HTTP 200 also comes back when no connection ended. That happens if the connection was over beforehand, if just a token was ended, or if the ID or token sent is unrecognized or another app's, and the response gives no reason. The detail worth logging is the list of ended connection IDs in the body, as in `{"revoked_connection_ids": ["ocon_01HV9Z"]}`, where an empty `revoked_connection_ids` means that this request ended no connection.